The owner of a small bakery chain told his developer to keep the ordering agent's cost low. The developer set up two helpers, wrote nothing about large parallel jobs, and assumed that omitting the setting meant the feature was off.

For an agent in Claude Managed Agents (beta) whose `multiagent` type is `multiagent_20261001`, the default is the reverse. Dynamic workflows, which are runs built for work with many pieces such as hundreds of documents, are on unless they are explicitly disabled. When workflows are unwanted or cost has to stay low, this member goes in the `multiagent` block:

```python
"workflows": {"type": "disabled"}
```

If the chain later wants its agent to process a year of supplier invoices, three changes go together. The block gets `"workflows": {"type": "enabled"}`, the `system` prompt gets a line saying when to start a run, and the session is created with a budget.